A startup CTO is trying to picture how her engineers' days would change if AI agents did more of the building. She is looking for an account from someone who leads a team that works this way. Anthropic's Claude Code product page quotes one such customer, Simon Last, a co-founder. He said: "Claude Code is moving our team up a level: we decide what needs to happen, and smooth the process so it can build and verify end-to-end." In his telling, the people choose the goals and clear the way, while Claude Code builds and verifies. He described a shift in his own work too: "A big part of my job now is to keep as many instances of Claude Code busy as possible."